**Reserved names and model names in official Claude Code plugins' analytics**

An official Claude Code plugin cannot send an event whose name already begins `tengu_…`, nor a property whose name the CLI reserves, whatever its capitalization; for some of those names the refusal applies only to a Choice, meaning a string given along with the list it comes from. A Choice naming a model is rejected as well, and the rejection identifies the key as sent. Two plugins sharing a name are judged separately, because identity follows the copy that made the call. These rules belong to the built-in `telemetry` mod.